**Trailing `*` in a Claude federation rule's `subject_prefix`: literal character or something special?**

It is special: the trailing `*` makes the value a prefix match. A federation rule in Claude API Workload Identity Federation compares `subject_prefix` with the `sub` claim of the Kubernetes service account token. This value therefore accepts every service account in the `inference` namespace:

```json
"subject_prefix": "system:serviceaccount:inference:*"
```

All of those identities then map to the one Anthropic service account that the rule targets. Use the wildcard only if every service account in the namespace should get that mapping. Otherwise write the full subject, such as `system:serviceaccount:inference:inference-worker`. A value of `system:serviceaccount:*` matches every service account in the cluster, so any pod could obtain a federated Anthropic token.